A new user who has just installed Anthropic's command-line coding assistant still has to log in, and the account to use is their Anthropic account. The prompt to log in appears by itself the first time the assistant is started. What triggers that prompt is the first run of the command that launches Claude Code in the terminal:

```
claude
```